The Zoom plugin's Mail reference, in Anthropic's knowledge-work-plugins repository, counts 41 endpoint operations, 26 path templates and 10 tags for the Zoom Mail API. A tag is a group of operations, and the endpoints sit under `/emails/mailboxes/{email}/`.

| Tag | Operations |
|---|---|
| Drafts | 6 |
| History | 1 |
| Labels | 6 |
| Mailbox | 1 |
| Messages | 10 |
| Messages.Attachments | 1 |
| Settings | 2 |
| Settings.Delegates | 4 |
| Settings.Filters | 4 |
| Threads | 6 |